Administrators who look after user accounts and organizational structure in nCino Mortgage can do that work directly from Claude by means of a plugin. The Claude marketplace on claude.com lists it under the name nCino Mortgage Admin MCP. Both halves of the administrator's job, the users themselves and the org structure they sit in, fall within what the listing says the plugin manages.